An airline-catering company on Claude Enterprise already has a usage chart powered by a credential from claude.ai. A developer building a searchable list of staff projects copies that credential into the new tool, reasoning that it came from the right settings page.

The page is right, but the key type is wrong. The claude.ai API settings page (`claude.ai/admin-settings/api-access`, shown as **API** under **Organization settings**) issues two different credentials. An Analytics API key serves the Claude Enterprise Analytics API and does not work with the Compliance API. A Compliance Access Key (`sk-ant-api01-...`) is the one that reads projects, chats, files, sessions and the Activity Feed through the Compliance API.

The developer leaves the Analytics API key with the chart and asks a primary owner or organization owner to create a Compliance Access Key on that same page.